**Q: Two networking questions on the Claude apps gateway with Amazon Bedrock: how do I cover several regions, and how do I point it at our VPC endpoint?**

For regions, define one Bedrock upstream per region in `gateway.yaml`, each with its own `region:`. Since they share a provider, each also needs a distinct `name:`. The gateway tries them in the order listed and moves down on failover. If a region is outside the US or is an AWS GovCloud (US) region, use a `models:` block, the section that holds per-upstream model IDs.

For the endpoint, set `base_url:` on the upstream to your VPC endpoint URL. A FIPS endpoint is configured the same way.